Some policy checks, like whether a pictured person looks under 25, call for the model's assessment. The Claude Cookbook's content moderation pipeline ("Content policy enforcement with Claude") collects these derived judgments in the same extraction call as every other field. An answer of `null` is reserved for content where the model genuinely can't tell, and it is not a way to skip the question. What sets these fields apart in the schema is a description that starts with `JUDGMENT:`.